An on-call engineer must return the Claude apps gateway to an older build, one earlier than v2.1.314. His plan is to delete the lines in `gateway.yaml` that restrict each team's account and leave the rest untouched.

That plan is unsafe. A `groups` list limits an upstream (an inference destination) to developers in certain identity provider groups, and deleting only that key opens the upstream to every developer. Before rolling back to a version earlier than v2.1.314, he should do the following:

1. Remove each upstream that has a `groups` list, as a whole entry.
2. Remove every `upstream_model` key and every pricing override that names one of those upstreams.
3. Keep at least one upstream in the file.

Skipping the second step blocks startup. A key or override that still names a removed upstream stops the gateway from starting, with the error `references unknown upstream`.